Dragging the mouse across terminal output was how Aiko, a technical writer, moved Claude Code's answers into her drafts. She often missed the first line or grabbed half of a neighbouring snippet.

The `/copy` command replaces that routine. Added in Claude Code 2.1.59 (February 26, 2026), it showed an interactive picker when code blocks were present, letting her choose an individual code block or the full response.

Aiko soon found that she wanted the entire answer nearly every time, so the picker was an extra step. Version 2.1.63 (February 28, 2026) added an option to that picker called "Always copy full response". Once it was selected, later `/copy` commands skipped the code block picker and copied the full response directly. Someone who usually needs one snippet out of several would leave that option unselected and keep choosing from the picker.